Registering an MCP gateway as a recipient of signed agent tokens happens in the settings file of a self-hosted Claude Managed Agents server. Put the gateway's hostname in `mcp.allowed_hostnames`. Next, name the gateway with an `https://` URL and state which MCP server URL prefixes may receive a token for it:

```yaml
  direct:
    audiences:
      - audience: https://mcp-gateway.example.com
        urls:
          - https://mcp-gateway.example.com
```

The name is `audience`, one per receiver, and the prefixes are `urls`. This block belongs under `agent_identity`, next to `issuer` and `key_file`.